**Session budgets in Claude Managed Agents**

A session budget is a hard cap on what a Claude Managed Agents session can spend, priced at public list rates. Its amount is expressed in cents, so "500" means $5. Once the session reaches the budget, it pauses with the `budget_reached` stop reason rather than starting new model requests. Changing the budget or removing it resumes the session. Deployments accept the same budget and apply it to each session that they start.